Before booking a family trip, Graciela, a database administrator, wants a list of the dates next month when she must stay reachable. She guesses at a URL under her own user record in PagerDuty, and it leads nowhere.

That path does not exist. The pagerduty-api skill in Anthropic's claude-tag-plugins repository states that the PagerDuty REST API has no `/users/{id}/oncalls` endpoint. The way to find when a user is on call is to filter the general `GET /oncalls` endpoint by that user's ID:

```
GET /oncalls?user_ids[]={id}&since=<start>&until=<end>
```

The `user_ids[]` filter selects Graciela, while `since` and `until` bound the month she cares about. If she appears in several escalation policies and only one matters, `escalation_policy_ids[]` narrows the list further. Each result carries `start` and `end`, which give her the dates.